# Decision Guide: sed/grep or yq for Claude Code Plugin Settings

Bash scripts in a Claude Code plugin can read the YAML frontmatter of `.claude/plugin-name.local.md` in two ways. The parsing guide of the plugin-settings skill, part of the plugin-dev toolkit in anthropics/claude-plugins-official, recommends sed/grep for simple fields and `yq` for complex structures.

**Whichever tool you pick, extract the frontmatter once.** When a script reads several settings, the guide advises storing the block between the `---` markers in a variable and taking every field from that cached copy, instead of re-parsing the file per field:

```bash
FRONTMATTER=$(sed -n '/^---$/,/^---$/{ /^---$/d; p; }' "$FILE")
```

**Choose sed/grep if the fields are simple.** The script then handles YAML details itself. Quoting is one of them: YAML regards `value`, `"value"` and `'value'` as equivalent, so the pipeline should end by stripping double quotes with `sed 's/^"\(.*\)"$/\1/'` and single quotes with `sed "s/^'\\(.*\\)'$/\\1/"`.

**Choose yq if the YAML is complex.** It installs with `brew install yq`. A single field is read by piping the cached frontmatter into `yq`, and a list is converted to JSON and then iterated with `jq`:

```bash
ENABLED=$(echo "$FRONTMATTER" | yq '.enabled')
LIST=$(echo "$FRONTMATTER" | yq -o json '.list_field')

echo "$LIST" | jq -r '.[]' | while read -r item; do
  echo "Item: $item"
done
```

The guide weighs `yq` as follows:

| In favor of `yq` | Against `yq` |
|---|---|
| Proper YAML parsing | Requires installation |
| Handles complex structures | Additional dependency |
| Better list/object support | May not be available on all systems |